**I have Python snippets for Claude Managed Agents but my app is TypeScript. How much translating of method names should I expect?**

Very little. Both SDKs place the Managed Agents resources under `client.beta.*` and share the same method names, so `client.beta.sessions.create` or `client.beta.agents.list` reads the same in either language.

Watch for deployment runs, where the resource name is spelled differently:

```
Python:      client.beta.deployment_runs.list
             client.beta.deployment_runs.retrieve

TypeScript:  client.beta.deploymentRuns.list
             client.beta.deploymentRuns.retrieve
```

That resource has just those two methods, `list` and `retrieve`. These calls belong to the Managed Agents beta, and the SDK adds the `managed-agents-2026-04-01` header to them automatically.